`/regulatory-legal:policy-redraft` is the command that the gap-surfacer status report, in Anthropic's regulatory-legal plugin (claude-for-legal repository), names as the next step for each open gap. It produces a marked-up redraft of the policy carrying `[verify]` tags, together with a change summary. The report describes that output as a proposal for the policy owner to review; the command does not directly edit the source documents.